# Code Review: Raw Responses on the Async Client After Upgrading to Anthropic Python SDK v1

This function was written for the 0.x Anthropic Python SDK, and it survived the v1 upgrade untouched. It uses `.with_raw_response`, which returns a response object with HTTP metadata instead of the parsed message.

```python
response = await client.messages.with_raw_response.create(...)
print(response.headers["request-id"])
body = response.text
message = response.parse()
```

**Comment 1: the class changed.** In 0.x this call produced a `LegacyAPIResponse` on both clients. With v1 the async client returns `AsyncAPIResponse` and the sync client returns `APIResponse`. These are the classes that `.with_streaming_response` was already using.

**Comment 2: `parse()` needs `await`.** On `AsyncAPIResponse`, `parse()`, `read()`, `text()` and `json()` are coroutines. Sync code keeps calling `response.parse()` as before.

**Comment 3: `text` is a method now.** Write `response.text()`, awaited here. The 0.x attribute `response.content` was replaced by `response.read()`. Both changes apply to the sync client too, so check the sync call sites in the same pull request.

**Comment 4: leave the header line alone.** Metadata remains plain attribute access. `.headers`, `.status_code`, `.url`, `.request_id`, `.retries_taken`, `.http_response` and `.elapsed` did not change.

Corrected version:

```python
response = await client.messages.with_raw_response.create(...)
print(response.headers["request-id"])
body = await response.text()
message = await response.parse()
```

**Optional cleanup.** Helpers that reached into `response.http_response` for JSON or iterators can be simplified, because v1 responses expose `json()`, `iter_bytes()`, `iter_text()` and `iter_lines()` themselves. On the async client, byte iteration reads `async for chunk in response.iter_bytes():`.